Suppose an agent built with the Claude Agent SDK edits a file in place by running `sed -i` through Bash, and the app later rewinds to an earlier checkpoint. Whether that edit disappears depends on the file's history. If no tool like Write or Edit had modified the file in the main conversation, the Bash change stays. Only when such a tool had modified that file there does `rewindFiles()` undo what the Bash command did. The same rule holds for other Bash commands, not only `sed -i`.